**Migrating open conversations to a newer model**

Long-running conversations begun on Claude Fable 5 can be continued on Claude Fable 5.1 with their `thinking` blocks still in the history. As of 2026-09-03, the Claude API does not fail such a request. It does ask whether the new model can read what the original model wrote, and Claude Fable 5.1 reads Claude Fable 5's blocks. Preserved thinking calls this kind of move an upgrade, and the test that it brings into play is the model check.